The Check server, which links Claude to the Check Payroll API, offers over 270 tools across 18+ toolsets, according to its listing in the Claude marketplace. A toolset is a grouping of those tools. The server can also filter access per toolset, so the groupings serve as units for scoping what is available.